After a slow overnight run, a QA lead called Dmitri suspects that some helper agents never learned how much time had passed. He has no record of what each one was shown.

In the Claude Cookbook's Python notebook "Multi-agent teams under latency pressure and budgets", the `run_agent` loop keeps that record. Right before every Messages API call, when `show_clock` is true, it appends the team's elapsed-time line to the newest user message and logs it:

```python
if show_clock:
    line = stamp_elapsed(messages, clock)
    log(hub, clock, name, f"[clock] {line}")
```

The log also holds `[task]` entries for what each agent was asked and `[report]` entries for helper reports delivered to the lead. Dmitri can read the log that `run_team` returns and confirm that every agent has `[clock]` entries. A clock line can only be added between API calls, so nothing updates while a response or a server-side tool is running.